# Briefing: The Dependent Tasks in initiating-coverage

**Subject.** `initiating-coverage` is a five-task skill in the equity-research plugin of Anthropic's anthropics/financial-services repository, used to draft reports that open coverage of a company. This briefing concerns Tasks 3, 4 and 5, the three that build on earlier work.

**The governing rule.** A prerequisite is an input that has to exist before a task can begin. The skill instructs Claude to verify prerequisites ahead of every task, and it adds a firm prohibition for the later ones: "Never execute Tasks 3-5 without verifying required inputs exist".

**Task 3, Valuation Analysis.** The financial model from Task 2 is required. The analysis covers DCF (discounted cash flow) and comparable companies, and it arrives at a valuation and a price target. Delivery has two parts, a valuation analysis written as a .md file and new Excel tabs placed in the Task 2 file.

**Task 4, Chart Generation.** The skill's task table lists Tasks 1, 2 and 3 as prerequisites, along with external data. The output is a set of 25-35 charts in PNG or JPG format, packaged in a single .zip file.

**Task 5, Report Assembly.** Every previous task, 1 through 4, has to be finished first. The result is the final report, a .docx document running 30-50 pages.

**Practical consequence.** The list of required inputs grows at each step, from one earlier task for the valuation, to three for the charts, to all four for the report. A request for Task 5 made before the charts exist would not meet its stated prerequisites.